A product owner at an online bookstore is reorganising work in Jira Cloud. Several checkout tickets belong under the big redesign initiative, and a few stray tickets should not be under any initiative at all.

Such an initiative is an epic in Jira, and the Agile API has a call for each direction. The Jira API reference in the jira-api skill of Anthropic's claude-tag-plugins repository lists them:

```
POST /rest/agile/1.0/epic/{idOrKey}/issue   # move issues into the epic
POST /rest/agile/1.0/epic/none/issue        # remove issues from their epics
```

For the checkout tickets she posts to the first path, replacing `{idOrKey}` with the redesign epic's ID or key. For the strays she posts to the second path, where the literal word `none` stands in place of an epic.